Desktop Commander is an extension listed on the Claude marketplace, where it is added with an "Add to Claude" button. It gives Claude access to the files and the terminal on the user's own local machine. With that access, the listing says, a user can "build, explore, and automate on your local machine," describing tasks in natural language rather than typing the commands directly.